While upgrading a code-review bot from Claude Opus 4.6 to Claude Opus 5.6, a developer drafts a lookup table that maps each old reasoning allowance to a new setting, so that 10000 tokens becomes one level and smaller values become another.

The table should be dropped. Under adaptive thinking, where Claude determines how much to reason, depth is controlled by `output_config.effort`, written `outputConfig.effort` in the Java and PHP SDKs and `OutputConfig.Effort` in C# and Go. An old `budget_tokens` value is not meant to be converted into a level. Begin from the recommended effort levels, then compare levels on your own evaluations, here a set of real pull requests. The Python arguments look like this, with `high` as an example:

```python
thinking={"type": "adaptive"},
output_config={"effort": "high"},
```

Effort guides thinking depth without guaranteeing a token count.